# Troubleshooting: a Get Work Item request fails

**Applies to:** the Claude API's beta endpoint `GET /v1/environments/{environment_id}/work/{work_id}`, which retrieves one work item (a unit of work) from a self-hosted environment.

**Which credential did the request carry?**
The endpoint takes a Claude API key. A request authenticated with the environment key is rejected, and so is one that presents the `secret` belonging to the work item. There are two platform exceptions to the API key rule: on Claude Platform on AWS and on Claude Models on Google Cloud (Anthropic managed), the request uses the credentials of that platform.

**Did the response come back with HTTP status 400?**
Open the response body and read `error.details.error_code`. Get Work Item has two specific codes, and both arrive with status 400:

| `error.details.error_code` | HTTP status |
|---|---|
| `claude_code_key_creator_not_member` | 400 |
| `organization_on_hold` | 400 |

Because the status is identical, only the code in the body tells them apart.

**Is the error something else?**
Those two codes are not the only possible failures. Like any method in the API, Get Work Item can also return the general HTTP errors.

**Do the headers match a reference request?**
The endpoint's optional headers are `anthropic-version`, `anthropic-beta` (an array of AnthropicBeta values) and `anthropic-workspace-id`. Anthropic's examples for the Claude API, AWS and Google Cloud all send this same pair, which makes it a useful baseline for comparison:

```
anthropic-version: 2026-10-21
anthropic-beta: managed-agents-2026-04-01
```